Deep expertise does not always require several agents. Where the work sits in one domain with established workflows, a single agent equipped with specialized Skills (domain-specific expertise for the agent) can supply that depth and avoid the complexity of coordinating multiple agents. The answer changes when distinct domains have to work together, as when legal review coordinates with financial analysis: then a multi-agent system, with suitable Skills for each agent, provides both specialization and coordination. This guidance comes from Anthropic's "Building Effective AI Agents."